The Linked platforms page (https://platform.claude.com/keys/linked-platforms) is where a customer manages an app after approving it for Linked billing, a Claude API beta in which the customer's Claude organization pays for the app's usage. There the customer can change the app's spend cap, the monthly US dollar amount that the app can bill, or unlink the app. The earlier steps, approving the app and setting any cap, also happen on Anthropic's pages and not inside the developer's product.